The QuickDesign skill's confirmation rules limit what a user's "yapalım", "go" or "proceed" covers when it is said about the plan. Such a reply approves the next concrete action, which is generating the banana edit (a Nano Banana image edit meant as a reference for a Seedance video run). It does not approve the rendered output, so the reference image still needs its own approval. The skill is part of the anthropics/claude-plugins-community repository.